When a GitHub Actions workflow wants Claude Code to use a tool from a custom MCP server, the `anthropics/claude-code-base-action` README shows two flags placed side by side in `claude_args`. One, `--mcp-config`, points to the server configuration. The other, `--allowedTools`, includes the server's tool in the allowed list. That tool's name is written with double underscores between `mcp`, the server name and the tool name, giving `mcp__server-name__custom_tool`:

```yaml
claude_args: |
  --mcp-config "mcp-config.json"
  --allowedTools "Bash(git:*),Read,mcp__server-name__custom_tool"
```